**`sts.amazonaws.com` is the wrong audience for Anthropic**

`sts.amazonaws.com` is the default audience of the token that IRSA (IAM roles for service accounts) injects into an Amazon EKS pod. It does not fit the Workload Identity Federation (WIF) exchange with the Claude API. A mismatch between the projected token's `aud` claim and the federation rule is the most common EKS-side reason a WIF exchange is denied. The fix is a projection that carries the Anthropic audience:

```yaml
- serviceAccountToken:
    audience: https://api.anthropic.com
    expirationSeconds: 600
    path: token
```